A junior associate is handed a patent on a lamp whose number begins with `D` and is told to compare it with a rival lamp. Out of habit, he starts listing the parts shown in the figures so he can match them one by one. The infringement-triage skill in the ip-legal plugin of anthropics/claude-for-legal warns against that approach. A `D` prefix, as in `D712,345`, marks a design patent under 35 U.S.C. §171, which has a different test, claim structure and damages than a utility patent. It has a single claim defined by the drawings, so charting a figure as if it were a utility claim element list is wrong doctrine. For these patents the skill tells Claude not to build a claim chart, not to run doctrine of equivalents and not to do element-by-element mapping.